Versatility, accuracy, integration and cost-effectiveness were the four reasons behind a model choice at the customer experience provider Humach. One model family could cover multiple use cases, and using it for many tasks spared the company from integrating disparate solutions. Humach and its partner Innovative Solutions also judged its responsiveness and output quality better than those of other models, and its availability on AWS simplified deployment alongside Humach's existing infrastructure. Their choice, per the Humach case study, which specifies no version, was Claude in Amazon Bedrock.